**Prompt engineering as a building block of context engineering**

Prompt engineering, the craft of structuring instructions to get better outputs from AI models, is "a fundamental building block within context engineering," according to Anthropic's guide "Best practices for prompt engineering for 2026" (November 10, 2025). The guide says the shift toward context engineering doesn't diminish its importance. Every well-crafted prompt becomes part of the larger context that shapes AI behavior, alongside conversation history, attached files and system instructions.